**Which scope lets me inventory plugins and connectors in our Claude organization?**

*I want a list of the plugin marketplaces and connectors we have. I expected a dedicated permission and found none among the compliance scopes.*

The scope is `read:compliance_org_data`, used through the Admin API. There it reads your organization's plugins and plugin marketplaces, including members' personal plugins and their files. It also reads the organization's connectors and members' connector requests, which is in beta.

These reads identify members. They carry user IDs, and some carry names and email addresses, so a Compliance Access Key with this scope reaches more than organization-level metadata.